Two situations are possible once an application stops running client tools for Claude: a final answer has been produced, or Claude stopped for a different reason that the application should handle. The loop's exit condition covers both, because every value other than `"tool_use"` ends it, including `"end_turn"`, `"max_tokens"`, `"stop_sequence"` and `"refusal"`. The Claude API field that carries this value is `stop_reason`.